**Our EKS pods read a token off disk for Claude. Can the Lambda functions copy that trick?**

*It took fewer steps to set up, so I'd like to standardize on it for everything we run in AWS.*

They can't. Workload Identity Federation (WIF) lets an AWS workload authenticate to the Claude API by exchanging an identity token, and there are two ways to obtain that token. Your pods use a Kubernetes-projected service-account token, read directly from disk with no STS call. That route saves two AWS configuration steps, but it works only inside a pod.

Lambda functions take the other route: calling the AWS STS `GetWebIdentityToken` API. It is the recommended path and works wherever the workload has AWS credentials, including Lambda, EC2, ECS and EKS. To standardize on one method across all of those, choose STS.